**Q: Our fallback path retries failed Claude requests on a pre-4.6 model with the same payload, and the retry always dies with a 400. The payload includes `inference_geo`. Related?**

Yes, that alone is enough to cause it. `inference_geo`, the Messages API parameter that selects where model inference runs, is supported on Claude 4.6 and later models only. A request that carries it to an earlier model comes back as a 400 error.

You have two ways to repair the fallback. Either strip `inference_geo` from the payload before retrying on the older model, or point the fallback at a model that accepts it, such as `claude-sonnet-4-6` or `claude-opus-4-6`. The second option is the one to take if the retry also has to run with `"us"` inference.